The replacement sequence for `anthropic_beta_claude_tag_slack_channel`, which points a Claude Tag Terraform resource at another Slack channel, spans three applies. Apply one carries `deletion_protection = false`, and also `enabled = false` when Claude is on in the old channel. Apply two puts the new channel's IDs in `slack`, which removes the old channel from Claude Tag permanently. Apply three restores `deletion_protection = true` and sets whichever `enabled` value the new channel needs. The Claude Tag API is in beta for Claude Enterprise organizations only.